**Is `{"type": "client"}` a truncated payload?**

*New to Inference hooks. One tool call arrived with that as its entire `tool_info`. I expected null placeholders, and maybe a list of what the tool can access.*

It's complete and valid. In the tool call frames that Inference hooks (Claude Enterprise only) sends to your AI security server, `type` is the only `tool_info` field present on every tool. A field that doesn't apply or isn't known is omitted; it is never set to `null`. In Python, read the optional ones defensively:

```python
info = block["tool_info"]
kind = info["type"]
origin = info.get("origin")
```

There is no access list either. `tool_info` tells you who runs or provides the tool, and says nothing about what that tool can reach.